Check the rules behind an identity provider's registration before planning to edit it over the Claude Admin API. In Workload Identity Federation, the registration is a federation issuer, and each federation rule built on it carries an OAuth scope. A caller using an OAuth token may change the issuer only when none of those rules has an `oauth_scope` outside `workspace:developer` and `workspace:inference`. The path for a single issuer is `/v1/organizations/federation_issuers/{issuer_id}`: fetch with `GET`, modify with `POST`.